For a veterinary clinic, a developer wants Claude Opus 5.5 to fill in appointment forms in a desktop scheduling program. She has started drafting JSON descriptions of "click" and "type" inputs, and she hopes to add a field of her own that names which form to click in.

The computer use tool on the Claude API makes that draft unnecessary and the extra field impossible. It is a schema-less tool: other tools need an input schema from you, but this one's schema is built into Claude's model and can't be modified. She declares a single entry in `tools`:

```json
{ "type": "computer_toolset_20260801" }
```

That entry supplies 17 member tools, including `screenshot`, `left_click` and `type`, which her application runs. If she needs an action with her own inputs, she can add a custom tool definition to the same `tools` array, provided it isn't named `computer`.